# Directors, management and guests compared in the board-minutes skill

In Step 2, on attendance, the board-minutes skill of the corporate-legal plugin in Anthropic's claude-for-legal repository handles each group of attendees differently. Claude begins by asking for the attendee list or, if the calendar connector is authorized, offering to pull it from the calendar invite.

| Group | What Claude is told to establish |
|---|---|
| Directors | The board composition in the practice-level CLAUDE.md is the starting point. Claude asks who was actually present, who was absent and whether any absent directors had advance notice. |
| Management | Claude asks who attended, such as the CFO, CAO or CTO. These attendees are typically listed separately from directors. |
| Guests | Claude asks about outside counsel, by name and firm, and about investment bankers, auditors or other advisors. A guest who came for specific agenda items only has attendance noted as limited to that item. |
| Chair and secretary | Claude asks who chaired the meeting and who acted as secretary. |

Notice comes up at an earlier point too. In Step 1, after the meeting is identified, Claude confirms whether proper notice was given or was waived, and the skill observes that a waiver of notice is a common exhibit. The same check covers whether the meeting was of the full Board of Directors or a named committee, its date and time, and where it was held: at an in-person address, on Zoom, on Teams or by telephone.

The skill describes board minutes as a legal record that must be accurate, complete and formatted to hold up under scrutiny, whether in a financing due diligence review, a regulatory inquiry or an M&A data room. It drafts them so that the user reviews and corrects instead of formatting and re-typing.